**What to re-check when comparing candidate models**

An evaluation that pits several Claude models against each other has to account for differences beyond answer quality. For every candidate, the team should establish whether extended thinking is supported, whether progress updates get written, which thinking blocks from earlier in the conversation are retained, and how the chosen `thinking` value is handled. Claude Platform specifies each of these four items per model. All of them belong to the Claude API's thinking feature.